**Q: During a Cowork task, a notice about copyright access popped up in the timeline right as Claude opened a news site. What is that?**

It's a notice that Claude Desktop v1.19367.0 (2026-07-07) added to Cowork. The copyright-access notice shows up in the session timeline when Claude in Chrome first operates on certain news publisher sites. Two details explain the timing you saw. The trigger is the first time Claude in Chrome operates on such a site, and it applies to certain news publishers rather than to every website. Seeing it at that moment matches the behavior that the release introduced.